**Q: How do I refresh the user's details at runtime in the Zoom Virtual Agent web SDK, and do I have to wait for anything first?**

Call `window.zoomCampaignSdk.updateUserContext()` from an async handler for the `zoomCampaignSdk:ready` event. The Runtime User Context Refresh example in the partner-built Zoom plugin (GitHub repository anthropics/knowledge-work-plugins) adds a conditional wait before that call:

```javascript
window.addEventListener('zoomCampaignSdk:ready', async () => {
  if (window.zoomCampaignSdk.waitForReady) {
    await window.zoomCampaignSdk.waitForReady();
  }
  window.zoomCampaignSdk.updateUserContext();
});
```

The `if` check means `waitForReady()` is awaited only when that method exists on the SDK object. When it is missing, the handler goes straight to `updateUserContext()`. The update call takes no arguments in the example; the user details are set earlier on `window.zoomCampaignSdkConfig`.